**Why not just turn it on everywhere?**

*If programmatic tool calling saves tokens, I'd rather set it as the default for all our services and move on. Any downside?*

There is a small fixed cost. On the Claude API, programmatic tool calling means Claude writes a script that calls your tools inside the code execution container (`code_execution_20260120` or later), so you take on container startup and script generation. In exchange you can get large savings on tool-result tokens and model round trips. Whether the exchange pays off depends on the shape of each workload.

Where you aren't sure, test first. Take a representative sample of traffic, run it with and without `allowed_callers` (the tool field that enables calls from code), and compare billed input tokens before enabling the feature broadly.